**We bumped the session budget after a workflow stalled. Which event confirms it picked back up, and does it always?**

Watch for `workflow_run.status_running`. In Claude Managed Agents (beta), the session's budget toggles a workflow run (one execution of an agent-written workflow) between running and idle. When the budget is reached, a running run pauses and you get `workflow_run.status_idle`. A run that the agent starts after that point begins idle from the outset. Raising the budget or removing it lets the run resume, and the resume sends `workflow_run.status_running`.

It doesn't always resume, though. If an interrupt also paused the run, changing the budget alone doesn't make it run again. Check whether your session was interrupted before you conclude that the budget change failed.